The Q2 2024 Financial Forecast Report, a sample output of the Chief of Staff agent example in Anthropic's claude-cookbooks repository, is a Markdown document about the fictional TechStart Inc. It opens with an executive summary and then gives current cash, runway (the months that cash will last) and revenue metrics. A monthly cash flow forecast table and key financial ratios follow. Later parts cover the impact of strategic initiatives, a fundraising timeline, risks with mitigation strategies, and immediate and medium-term recommendations. An overall financial health score is the last headed part.